Not every Claude Mythos model is documented alongside a Claude Fable model. Versions 5, 5.1 and 5.2 of Fable and Mythos appear in combined system cards, which are Anthropic's detailed model documentation, but Claude Mythos Preview has a document to itself. Readers looking for that model should go to https://www.anthropic.com/claude-mythos-preview-system-card, the address of the Claude Mythos Preview System Card.